From over 20 minutes to near-instant responses: that is the drop in customer wait times that Anthropic's case study reports for a live event ticketing company after it brought Claude into its customer support. The company is StubHub, which uses Claude through the Claude Platform. The figure describes how long StubHub customers waited for a support response before and after the change.